**After a Claude Desktop update, even Chat fails with "Claude Code crashed" on Claude for Government. We pin Claude Code's version, but surely that only touches Code?**

It touches all three. Claude Desktop's agent helper contains the Claude Code that runs Chat, Cowork, and Code, and an app update can bring a version above the `requiredMaximumVersion` in the device's Claude Code managed settings. Sessions then fail to start with **Claude Code crashed**, **Claude Code couldn't start** (in Chat and Cowork from Claude Desktop 5.1231.0), or **Managed settings kept Claude Code from starting**. To confirm, check whether `main.log`, the app's log, says Claude Code "is newer than the maximum version allowed by your organization". Raise or remove `requiredMaximumVersion` in those settings on the device.